If the personal instructions you keep in `~/.claude` no longer seem to load, and you run Claude Code v2.1.347 or later, check whether you've pointed Claude Code at a different config directory. The remedy for an existing `CLAUDE.md` is a one-line import placed in `$CLAUDE_CONFIG_DIR/CLAUDE.md`:

```markdown
@~/.claude/CLAUDE.md
```

On those versions, instruction files in `~/.claude` can stop loading when you set `CLAUDE_CONFIG_DIR`.